**Q: `failed: oom` in Claude Science, running locally. Fix?**

That error, like **Out of memory**, means the code ran out of memory. When Claude Science (beta) code running in the virtual machine on your own computer fails with either message, do two things in order: raise the memory limit, then ask Claude to try again.

The Claude desktop app may also show a notice reading **This analysis ran out of memory**, with a button that raises the limit, such as **Raise limit to 12 GB**. If you use that button, be aware that applying the new limit stops any jobs that are running.